A freelance mobile developer in Lisbon could not travel to California in May 2026. He has heard colleagues mention an event where the people who build Claude gave talks and showed demos, and he wants to know what it was and whether he missed it for good.

The event is Code w/ Claude, Anthropic's developer conference, and the edition his colleagues mean is Code w/ Claude 2026 San Francisco. He can still watch material from it, because Anthropic recorded content there and offers it for replay. The recordings cover three kinds of content: keynotes, demos, and conversations with the teams behind Claude. Anthropic describes them as "Recorded at Code w/ Claude 2026 San Francisco and ready to replay." For the developer, this means he can watch those keynotes, demos and team conversations without having been in San Francisco.